A developer named Kwame wants his company's Claude Enterprise organization connected to an internal tool, and he wants teammates to see each other's project work. He sends the request to a colleague who holds the Admin role, and she replies that she can't switch any of it on.

She is right. On Claude Team and Enterprise plans, only Owners and the Primary Owner can enable these features:

- native integrations
- custom integrations
- capabilities
- public projects
- project sharing

Turning on the new version of projects (beta) is limited to the same two roles. Admins and Users can do none of this. Kwame should redirect his request to an Owner or the Primary Owner and ask for custom integrations and project sharing to be enabled.